**Why the Amazon Bedrock retention-mode step for ZDR runs check, record, set, test**

A platform company that offers zero data retention (ZDR) on Claude models to its end customers through Amazon Bedrock sets its ZDR account's retention mode to `none`. Under that mode, Amazon Bedrock blocks any model that would store requests or responses. A careless switch can therefore cut off a model in use, which is why the four stages have a fixed order. The step is done in each AWS region in use, and only in accounts that have ZDR.

*Check* comes first because it can stop the change. The request titled "Check a model's effective mode and allowed modes" in AWS's data retention guide exists only on the `bedrock-mantle` endpoint and returns `allowed_modes`. A model whose list contains `none` is usable with ZDR in that account. When a checked model lacks `none`, the mode stays put. It also stays put when the account or project serves Claude Fable, which `none` can block. Both cases go to the Anthropic account team, and so does an account or project set up for Enterprise Frontier Safeguards, before any change.

*Record* comes second. Writing down the current mode preserves a value to return to.

*Set* is third, and it covers both `bedrock-runtime` and `bedrock-mantle`, since each has its own setting.

*Test* has to be last. Some models don't appear in the check, possibly because Amazon Bedrock offers them only on `bedrock-runtime`. Each of them gets a test request once `none` is active. An answer shows that the account can use that model with ZDR. A `ValidationException` about the retention mode calls for restoring the value saved in the second stage and contacting the Anthropic account team.